Suppose an application on Claude Models on Google Cloud (Google managed) starts a turn in one project and tries to resume it from a second. The second project can't use the resumption token, the value that the Resumable Messages beta supplies for continuing a turn. Tokens are ordinarily tied to the receiving organization and workspace, and on the Google managed platform the unit that replaces those two is the Google Cloud project.